Gustavo's cooking-school app injects recipe footage into Zoom classes from a Windows machine. The video plays smoothly, but the tomatoes look the wrong shade and the students have noticed.

"Color Looks Wrong" is one of the common issues in the Zoom plugin's Windows Send Raw Video example (anthropics/knowledge-work-plugins). It attributes the problem to an RGB/BGR order mismatch or a wrong YUV conversion, and its fix is to verify the color space conversion formula. The Zoom Video SDK takes YUV420 frames, so Gustavo's pixels pass through a conversion first. He can check his code against the example's `RGBToYUV420`, which reads BGR order and uses BT.601:

```cpp
int R = rgb[rgbIndex + 2];  // BGR order
int G = rgb[rgbIndex + 1];
int B = rgb[rgbIndex + 0];

int Y = ((66 * R + 129 * G + 25 * B + 128) >> 8) + 16;
int U = ((-38 * R - 74 * G + 112 * B + 128) >> 8) + 128;
int V = ((112 * R - 94 * G - 18 * B + 128) >> 8) + 128;
```